How can reviewers at a water-sports retailer learn that a new version of a Claude plugin exists before staff receive it? Their script watches the last-modified time and tends to report the change only after it has gone live.

The Plugins API explains the delay. A waiting version, stored ahead of being served, moves the plugin's `updated_at` when it becomes the served version. It does not necessarily move `updated_at` when it is stored.

The field to track is `latest_version_id`, the plugin's newest version, prefixed `pluginver_`. On each run, list the plugins with `GET /v1/organizations/plugins?limit=100`, compare each `latest_version_id` with the value saved from the previous run, and treat a difference as a new version.

Listing takes an Enterprise Admin API key and accepts the `read:plugins` scope. Claude Console organizations and those with HIPAA readiness enabled cannot use this API, which is for Claude Enterprise organizations.